**Question: Which field tells me I've already handled a Managed Agents webhook?**

Use `event.id` on the object that `client.beta.webhooks.unwrap()` (beta, Python SDK) returns. That ID belongs to the event and not to the delivery attempt, so every retry of one event repeats it unchanged. It is the same value as the `webhook-id` header.

Check it after verification and before any side effects. In a Flask route:

```python
if event.id in seen_event_ids:
    return "", 204
seen_event_ids.add(event.id)
# process event.data here
```

Here `seen_event_ids` is a collection that your application maintains. A repeat still gets a 204, because any 2xx response acknowledges the delivery. Resource IDs such as `data.session_id` name the session, so they are no substitute for the event's own ID.